While wiring up a nightly report of agent activity for a news publisher, Dan reaches the part of his curl command that signs the request with AWS credentials. He has typed `aws:amz:` and the region, and the string needs one more piece at the end: the name of the service. He would rather not guess.

For List Sessions on Claude Platform on AWS, the service name is `aws-external-anthropic`. List Sessions is the beta Claude API endpoint `GET /v1/sessions`, which returns Managed Agents sessions, and on this platform the request is signed with AWS SigV4. The complete signing string goes in curl's `--aws-sigv4` option:

```bash
--aws-sigv4 "aws:amz:$AWS_REGION:aws-external-anthropic"
```

The same name opens the hostname, `aws-external-anthropic.$AWS_REGION.api.aws`, and the same `$AWS_REGION` variable appears in both. Dan pairs the option with `--user "$AWS_ACCESS_KEY_ID:$AWS_SECRET_ACCESS_KEY"`.